# How to set up automatic issue triage with Claude Code Action

Claude Code Action is a GitHub action that runs Claude Code on pull requests and issues. Its solutions guide, `docs/solutions.md` in the `anthropics/claude-code-action` repository, offers an Issue Auto-Triage and Labeling workflow for categorizing and prioritizing new issues automatically.

**Step 1: Add the helper scripts.** The workflow depends on `scripts/gh.sh` and `scripts/edit-issue-labels.sh`, and both must be present in your own repository. The `scripts/` directory of the claude-code-action repository holds examples.

**Step 2: Define the trigger and permissions.** The job runs when an issue is opened, and it needs write access to issues plus `id-token: write`.

```yaml
name: Issue Triage
on:
  issues:
    types: [opened]

jobs:
  triage:
    runs-on: ubuntu-latest
    permissions:
      issues: write
      id-token: write
    steps:
      - uses: actions/checkout@v4
      - uses: anthropics/claude-code-action@v1
```

**Step 3: Tell Claude how to reach GitHub.** The example prompt routes GitHub access through `gh.sh` and lists three commands:

- `./scripts/gh.sh issue view [number]` displays the issue.
- `./scripts/gh.sh search issues "query"` looks for similar issues.
- `./scripts/gh.sh label list` shows which labels are available.

**Step 4: Explain how to apply labels.** The prompt gives this command. It takes no issue number, because the number is read automatically from the workflow event.

```
./scripts/edit-issue-labels.sh --add-label "label1" --add-label "label2"
```

**Step 5: Allow the two scripts as tools.** The `claude_args` input names them in `--allowedTools`:

```yaml
claude_args: |
  --allowedTools "Bash(./scripts/gh.sh:*),Bash(./scripts/edit-issue-labels.sh:*)"
```

The guide's expected output is issues that are labeled and categorized automatically.